**Q: Claude put a 🏁 on our alert. That means it finished looking, not that the outage is over, yes?**

A: Correct. The claude-tag-oncall plugin for @Claude Tag uses a flag rather than a checkmark so it reads as the investigation finishing, not the incident being resolved. On every investigation, asked for or not, Claude keeps exactly one reaction on the alert. It is 👀 from the moment Claude starts looking, swapped when done for 🏁 `checkered_flag` (🔁 `repeat` for a flapping close, or the verdict a person still has to act on). The swap removes 👀 rather than leaving it behind, and it covers every relay of the alert deduped into the same thread, not just the first.